Scenario Analysis is flagged CRITICAL in Task 5 (Report Assembly) of the initiating-coverage skill, part of the equity-research plugin in Anthropic's anthropics/financial-services repository. It must give specific quantified parameters for each scenario. The bull case covers specific parameters, catalysts, probability and valuation. The base case is the most likely scenario and comes with its rationale. The bear case sets out downside triggers and parameters. A comparison table and analysis complete it.